Before a skill in the Claude for Manufacturing plugin can use the profile at `profile_path` or a rate at `rates_path`, the plant's private memory pages have to be brought into the task. The step that does this, by listing the user's artifacts, is called `setup_page_first`, and it comes ahead of all other work. It belongs to the `find` command, which `shared/replies.md` requires skills to run first:

```
python3 -I <this skill's folder>/../../shared/scripts/plant_setup.py find
```

The working directory must be the task's own folder, because the script will not run within the plugin's folder.